Untrusted data should stay out of one part of a Claude API request built with the Anthropic Ruby SDK, because values placed there take precedence over documented parameters that share their name. Data passed that way can replace what the application set through the documented arguments, which is a security concern. The part in question is the group of `extra_` options inside `request_options:`, namely `extra_headers`, `extra_body` and `extra_query`.